An older Model Context Protocol (MCP) SEP may hold `Final` status with no conformance test attached, and that breaks no rule. Proposals finalized before the conformance requirement took effect carry no obligation to add tests afterward, although anyone who wants to contribute them is welcome to. The requirement in question comes from SEP-2484 (created 2026-03-27), whose backward compatibility terms declare it not retroactive, so it binds only in-scope Standards Track SEPs that move to `Final` later.